Someone who wants to see which Claude Code plugins are already installed runs `/plugin list`, which is shown without a plugin name. Viewing the details of a particular plugin takes `/plugin info <plugin-name>`, and adding one takes `/plugin install <plugin-name>`. These three management commands are the ones given in the plugins reference of the claude-automation-recommender skill, part of the claude-code-setup plugin.